**Go service: which `HoldReason` lets me reset `OnHold` after a suspension?**

*Some stored connections say `lost`, others `invalid_grant`.*

Only `invalid_grant`. In the token refresh pattern for Claude Platform Linked billing (beta), a connection ties a customer's Claude organization to one of your user profiles, and its hold flag means the refresh token might have been used. When a suspension ends, clear the flag only where the reason is `invalid_grant`. Leave `lost` connections held, since sending their refresh token again can end the customer's link.

Field names vary by language: `OnHold` and `HoldReason` in Go and C#, `onHold` and `holdReason` in TypeScript, Java and PHP, and `on_hold` and `hold_reason` in Python.